Rewriting a self-hosted Managed Agents (beta) worker from Python into TypeScript or Go means changing where the worker class comes from. Python code gets it from `anthropic.lib.environments`. The TypeScript version looks in `@anthropic-ai/sdk/helpers/beta/environments`, and a Go version uses the package `anthropic-sdk-go/v2/lib/environments`. All three locations provide a class with the same name, `EnvironmentWorker`.

```typescript
// TypeScript
import { EnvironmentWorker } from "@anthropic-ai/sdk/helpers/beta/environments";
```